**I'm on usage tier 2 of the Claude API and have been clicking around the Console for ten minutes looking for a way to edit my billing address. What am I missing?**

Look for the pencil icon. In the Claude Console, go to Settings > Billing and click the pencil icon to the right of your current card number, then update the payment method. On self-serve API accounts, which cover usage tiers 1-4, the billing address is tied to the payment method, so updating the payment method is how you change the address. The direct route under Settings > Billing > Billing Addresses is the one for customers on paid API contracts. Your billing address determines how taxes are calculated on your Claude purchases.